**Building a model dropdown for our internal playground, which runs on Google Cloud's Agent Platform. Can I list Claude Mythos 5.2 next to Claude Fable 5.2 as a regular option?**

Label it differently, because Claude Mythos 5.2 has limited availability on Claude Models on Google Cloud (Google managed). The same applies to Claude Mythos 5.1 and Claude Mythos 5. Their IDs are `claude-mythos-5-2`, `claude-mythos-5-1` and `claude-mythos-5`.

The Fable models carry no such label. Use `claude-fable-5-2` for Claude Fable 5.2, `claude-fable-5-1` for Claude Fable 5.1 and `claude-fable-5` for Claude Fable 5.

Claude Mythos Preview is a separate case. It is a research preview that this offering provides to invited customers, and Project Glasswing (anthropic.com/glasswing) has more information.